# Annotated commit history: porting a ticket bot to async tools

These commits moved a TypeScript ticket bot to async tools in Claude Managed Agents (beta, header `managed-agents-2026-04-01`). With async tools, the agent can answer messages while its tool calls are still running.

**`docs: list what the client assumes about sessions`**
The bot was written for sessions without async tools, so the port began with an audit. The list covered idle events, webhooks, event order, tool results, `requires_action`, failed turns and reconnecting, because a client's beliefs in any of those areas may stop being true.

**`chore: update the session tool runner`**
Code that serves calls with the session tool runner or `EnvironmentWorker` has to be on the latest version before async tools are used. We also looked at `maxConcurrentCalls`, the option to consult for how many calls run at the same time. The option is `max_concurrent_calls` in its base spelling and `MaxConcurrentCalls` in Go.

**`fix: stop waiting for webhooks to discover calls`**
A webhook for a call might never come while the session stays `running`. The two alternatives are holding a stream open and listing the events of `running` sessions too. The bot now holds a stream.

**`fix: run each call once`**
The old handler ran every call that an idle event listed. One call can appear in several idle events, which could have closed or updated a ticket twice. The handler now reacts to the call's own event and ignores IDs that it has already started.

**`refactor: drop the agent.message dependency`**
The bot assumed that all of the agent's text would arrive as `agent.message` events. A client shouldn't depend on that event in a session with async tools, so no step waits for it anymore.